`grafana/mcp-grafana` is the official Docker image of the Grafana MCP server, and a Claude Code user who wants that server on their own computer can get it through a marketplace plugin. The server component is run locally in Docker on the user's machine. The plugin that runs this image is Grafana (self-hosted), which connects Claude Code to a live Grafana instance.